**What does the tutorial-based loop send back for each tool call?**

*Hi all! I'm following the example Python loop based on Anthropic's "Build an async tool loop" tutorial for the Claude Messages API. Does anything block while `run_tests` is going?*

Answers to those tool calls don't. When Claude calls `run_tests`, the loop starts the tests and immediately replies with a `tool_result` whose `status` is `"running"`. When Claude calls a quick tool, the loop replies immediately with a final result, even while the tests are still running.

Late results get a free ride: whenever the loop answers calls, any late results that are ready go in the same message. If the tests finish just as Claude calls a quick tool, one message carries both the quick tool's result and the test outcome.